**`citations_delta` and its `citation` field**

`citations_delta` (`CitationsDelta`) is one of the delta types that a `content_block_delta` event can carry in a Claude Messages API stream. Its payload is a single field named `citation`, which holds an object of one of five types:

- `CitationCharLocation`
- `CitationPageLocation`
- `CitationContentBlockLocation`
- `CitationsWebSearchResultLocation`
- `CitationsSearchResultLocation`

The first three names begin with the singular `Citation`, and the last two with the plural `Citations`.